**Choosing which range fields to read from a citation (Python)**

No single pair of start and end fields exists across all Claude API citations. A plain text passage is located by `start_char_index` and `end_char_index`, a PDF passage by `start_page_number` and `end_page_number`, and a custom content passage by `start_block_index` and `end_block_index`. Code that jumps to a cited passage has to pick the right pair, and the field that settles the choice is the citation's `type`.

```python
RANGE_FIELDS = {
    "char_location": ("start_char_index", "end_char_index"),
    "page_location": ("start_page_number", "end_page_number"),
    "content_block_location": ("start_block_index", "end_block_index"),
}

# citation: one parsed JSON citation object
start_key, end_key = RANGE_FIELDS[citation["type"]]
```